**Our migration ends Friday. Any harm in clearing `media/` and `slab/` today to stay on schedule?**

*I figure the platform would stop me if those files still mattered.*

It won't stop you. With Enterprise Frontier Safeguards (EFS, in beta) on Claude Platform, clearing those prefixes in your Amazon S3 bucket too early loses data, and Anthropic doesn't warn you when that happens.

The prefixes do need to be empty before you delete the storage destination, which is Anthropic's record of the bucket, but time does most of that work. Most of what's there leaves by itself a few days after the retention period ends for the last data sent to the bucket. Delete nothing before that point, even if it pushes the teardown past Friday.